Lumin is a plugin in the Claude marketplace, listed at claude.com/marketplace/plugins/lumin. It lets a user handle contracts, templates, e-signatures and PDFs in Lumin without leaving a Claude chat. Once Lumin is connected to Claude, the user can create an agreement, send it out for signature, and track it until the signing is complete.